**The `tool_use` stop reason**

`tool_use` is the stop reason on a Claude API response that requests tool calls, and it applies even if the response also includes a text block. In the traditional tool-calling run of the Claude Cookbook's Programmatic Tool Calling tutorial (November 24, 2025), claude-sonnet-4-6 wrote "Now let me get the Q3 expenses for all engineering team members:", followed it with eight `get_expenses` calls, and stopped with `tool_use`. The Python agent, on the Anthropic SDK's beta Messages endpoint with `advanced-tool-use-2025-11-20`, checks the field before running tools:

```python
if response.stop_reason == "tool_use":
    messages.append({"role": "assistant", "content": response.content})
```